The plugin folder, in a submission to the Claude plugin directory, is the folder that contains `.claude-plugin/plugin.json`, the plugin's manifest. It can be the root of the repository or a subfolder. For a plugin kept in a subfolder called `your-plugin`, the manifest sits here:

```
your-plugin/.claude-plugin/plugin.json
```

When the submitted folder has no such file, validation in the developer portal on claude.ai reports **No plugin.json**. That finding blocks submission until the problem is fixed and validation runs again.